A treasury analyst sees that one wallet has many outgoing movements of one token. A proposed rule for them also limits amounts and names a counterparty, and she doubts that the large group survives those extra limits.

Her doubt is reasonable. In the TRES Finance plugin for Claude Code, the discovery step of tres-rollup-rules groups sub-transactions only at the (wallet, asset, direction) level. It never applies a candidate's full filter combination: fees, method_ids, subtx_type, amount bounds, counterparty and excludeRollups together.

The tres-rollup-review skill does apply that combination, per rule, through the `subTransactionRollupRulePreview` query, which runs the TRES engine's real `query_sub_transactions`. Two things result. The first is the exact match count, which feeds the zero-match gate: a rule that matches nothing must not be created. The second is overlap awareness before creation, so the analyst only ever sees viable proposals.